**Anthropic's example Claude routing prompt is long, and most of it looks like sample tickets. How many are there, and what do they buy me?**

The numbering runs to example 9. One worked example comes first to demonstrate the output format, using a customer who wants to praise a fiber internet installer. An `<examples>` tag then introduces the numbered ones, starting at 2. Each pairs an input `<request>` with the expected `<summary>` and `<intent>`. The output half of example 2 reads:

```
Example 2 Output:
<summary>User leaves a positive review of their experience.</summary>
<intent>Support, Feedback, Complaint</intent>
```

Including solved samples like these is called few-shot prompting. It shows Claude how responses should be formatted, and it improves both accuracy and consistency.